The owner of an online tea shop pays for ads that appear when people search for her shop's name. Her site also shows up in the unpaid results for those same searches, and she wonders how much the two overlap.

Attribution PPC & Organic - Automations.app, a plugin that can be added to Claude from the Claude marketplace, has a skill for this question: `attribution-brand-cannibalization`. It is meant for cases where the overlap between brand PPC (pay-per-click ads) and organic search is the primary task.

The skill separates brand paid search intent from brand organic search intent. It does so with two inputs: approved query classification and aggregated keyword reports. It also preserves unknown query buckets, so queries that fall in an unknown group remain there in the analysis. The skill is one of 16 in the plugin, all of them listed as read-only.